Amara is writing automated tests for a tool that removes retired key configurations from her company's Anthropic organization. She wants a mocked failure for the "forbidden" case and needs to know which specific code the real service can attach to a 403.

The tool wraps Delete External Key, a beta organization endpoint of the Claude API that deletes an external key config with `DELETE /v1/organizations/external_keys/{external_key_id}`. Among its listed errors is `sandbox_egress_restricted`, returned with HTTP status 403. The string is the value of `error.details.error_code` in the response body, so Amara's mock should return status 403 with that field set to `sandbox_egress_restricted`, and her handler should read the same field.

The endpoint's other listed code, `external_key_in_workspace_policy`, uses status 400 and deserves its own test. A further test should cover the general HTTP errors, which any Claude API method can return.